**Q: If I let the Zoom Meeting SDK for Windows do the rendering, I get speaker tracking and screen share display for free, and if I draw raw frames I build them myself. True?**

True. The comparison in the partner-built Zoom plugin's Meeting SDK (Windows) skill (anthropics/knowledge-work-plugins) shows that the SDK-rendered approach, using `ICustomizedVideoContainer`, has built-in active speaker tracking through `VideoRenderElement_ACTIVE` and built-in screen share display through `ICustomizedShareRender`. The self-rendered approach, using `IZoomSDKRenderer` and raw data, leaves active speaker tracking as manual work, and screen share must be displayed manually from raw data. A hybrid app that combines both approaches is listed as a mix on each of these features.